**Design note: serving Claude Code's WorktreeCreate event from an HTTP endpoint**

A WorktreeCreate hook can be an HTTP hook (`type: "http"`), in which case Claude Code sends the event JSON as a POST request body and reads the result from the response.

**Request.** Besides the common input fields, the body includes `name`, the slug that identifies the new worktree:

```json
{
  "session_id": "abc123",
  "transcript_path": "/Users/.../.claude/projects/.../00893aaf-19fa-41d2-8238-13269b9b3ca0.jsonl",
  "cwd": "/Users/...",
  "hook_event_name": "WorktreeCreate",
  "name": "feature-auth"
}
```

A name that the user didn't choose is auto-generated and looks like `bold-oak-a3f2`.

**Response.** Where a command hook prints the path to stdout, an HTTP hook returns it as `worktreePath` inside `hookSpecificOutput`:

```json
{ "hookSpecificOutput": { "hookEventName": "WorktreeCreate", "worktreePath": "/absolute/path" } }
```

**Outcome.** No allow or block decision is involved. The returned directory becomes the isolated session's working directory, while a failed hook or a missing path ends worktree creation with an error. Any `systemMessage` or `continue` in the response is discarded.

**Path handling.** A relative value is resolved against the directory the hook ran in, with `.` and `..` segments collapsed. If the result isn't a directory Claude Code can enter, the session reports an error naming that path and exits with code 1. The collapsing applies to relative paths only: an absolute path containing such segments is refused, as is any path through a symlink below the repository root.